**Q: I'm pasting Binder Gauntlet back-test numbers into a slide for my team. The confidence scores basically show how tightly things bind, so I can label them that way, right?**

No. Structure-predictor confidence is not affinity, and nothing on Anthropic's Binder Gauntlet back-tests page (binder-gauntlet/backtests.md in anthropics/life-sciences) is a binding measurement. That is one of four limits the page says to keep attached when the numbers travel: "presumed negatives, constructs that are not marketed formats, survivors that validate no threshold, confidence that is not affinity." The other three mean that the non-binders are only presumed not to bind, that constructs such as single-chain antibodies are not the marketed formats, and that the "survivors", the sixteen marketed or clinical reference proteins, validate no developability threshold. All four belong on your slide.